**Is there a way to tell who put a service account into a workspace? Several people and scripts manage ours, and I'd like to know where a membership came from.**

Look at `created_by_actor_id` in the Claude API's `ServiceAccountWorkspaceMember` object, which is what `POST /v1/organizations/service_accounts/{service_account_id}/workspaces` returns. That field holds the tagged ID of the actor who created the membership, in the form `user_...` or `svac_...`, where `svac_...` is the prefix used for service account IDs. Its type is string or null, so your code shouldn't assume that an ID is always present. Don't confuse it with `service_account_id`, which identifies the account that holds the membership.